An identifier that begins with `slch_` refers to a Slack channel by the channel object's `id`, which is a different thing from the `channel_id` that Slack uses. When a Terraform configuration needs to know which channel a Bundle is attached to, this `slch_` form is the one that the Anthropic Terraform provider reports. It appears as a String in the read-only `slack_channel_id` attribute of the `anthropic_beta_claude_tag_bundle_target` data source.

```hcl
data.anthropic_beta_claude_tag_bundle_target.example.slack_channel_id
```